Jun is a solo founder building the website for a tea subscription service. He has looked at many machine-generated interfaces that resemble one another, and he wants his product cards and checkout form to look as though someone designed them for his shop.

Among the official Claude Code plugins, frontend-design targets this problem. It provides one skill, also named frontend-design, which is best for creating polished UI components. A skill is packaged expertise made of workflows, reference materials and best practices.

The skills reference of the claude-automation-recommender skill, in the claude-code-setup plugin, states the value this way: "Creates distinctive, high-quality UI instead of generic AI aesthetics." The same reference points projects that use React, Vue or Angular toward it. Jun adds the frontend-design plugin with the `/plugin install` command.